**`workspaceId` in TypeScript and PHP, `workspace_id` in Python, Ruby and Rust**

`workspaceId` is the name that the beta TypeScript and PHP clients for Claude Models on Google Cloud (Anthropic managed) give the workspace ID constructor value. Python and Ruby spell it `workspace_id`. All four call the Google Cloud project value `project`. Rust uses methods instead: `.project()` and `.workspace_id()` on `google_cloud::ClientBuilder::from_env()`. Whichever form applies, the value given in code wins over the environment variable.

```typescript
import { AnthropicGoogleCloud } from "@anthropic-ai/google-cloud-sdk";

const client = new AnthropicGoogleCloud({
  project: "orders-app",
  workspaceId: "wrkspc_...",
});
```